# The memory object in Claude API memory stores

In the Claude API's beta memory stores, a memory is a text document placed at a path within a store. The API represents it as a `BetaManagedAgentsMemory` object with `type: "memory"`. Several of its fields answer different questions about identity and history, and they are easy to confuse.

## Location: `path`

The path is hierarchical, as in `/projects/foo/notes.md`. It is unique within a store, and letter case is significant, so `/Notes.md` and `/notes.md` are two different paths. A memory's path can change over its lifetime.

## Identity: `id`

The `id` is a `mem_...` value, and it does not change when the path does. Retrieve, update and delete operations all take this ID, which makes it the stable handle for an application to keep.

## Current state: `memory_version_id`

This `memver_...` value names the memory version that holds the memory's content right now. A version carries no flag announcing that it is the latest. Someone looking at a set of versions identifies the current one by comparing each version's ID against the memory's `memory_version_id`.

## Time and authorship

`created_at` records when the memory was created, and `updated_at` records when it last changed. Both are RFC 3339 strings, such as `2019-12-27T18:11:19.117Z`. The author of the most recent change is found one step away: it is the `created_by` field on the memory version that `memory_version_id` references.